**When a slow command holds Claude up in VS Code**

A long-running command or subagent can leave Claude waiting in the middle of a turn in the Claude Code VS Code extension. You can let the work keep going while Claude moves on with its turn, and Claude receives a notification when the work is done. To do so, find the command's or subagent's entry in the chat panel and click the action beneath it, labeled **Run in background**, when that action is shown.